`status="active"` and `workspace_id`, passed together to `client.organization.api_keys.list` in the Python SDK, make the Claude Admin API return the active API keys of one workspace. Each result exposes an `id`, a `name` and a `status`. Because a workspace filter is present, keys scoped to the organization are absent from the results, although such keys can work in several workspaces.

```python
client = anthropic.Anthropic()

api_keys = client.organization.api_keys.list(
    limit=10, status="active", workspace_id="wrkspc_01JwQvzr7rXLA5AGx3HKfFUJ"
)

for api_key in api_keys:
    print(f"{api_key.id}: {api_key.name} ({api_key.status})")
```